A director at a marketing agency runs two kinds of work. Client articles need some flexibility but must follow house rules, while campaign brainstorming should roam freely. She asks whether one AI setup suits both.

Anthropic's "Building Effective AI Agents" guide separates them by how much control they need. For moderate control requirements, such as customer support, content creation and data analysis, it suggests considering hierarchical multi-agent systems. There, a supervisor agent can enforce business rules while specialist agents handle the complexity, which provides flexibility with oversight. The client articles fit this group.

Brainstorming belongs with research and complex analysis under low control requirements, where the guide says collaborative multi-agent systems become viable. When the goal is exploring possibilities or handling truly complex problems, the guide says the unpredictability of collaborative agents becomes "a feature, not a bug."